Taking on more complex tasks and delivering greater impact while keeping the company's IP private and protected is what one early customer credited Claude with allowing. In that customer's view, Claude feels to team members like an extension of their own work and expertise. The assessment appeared in Anthropic's Claude Enterprise announcement of September 10, 2024, and came from GitLab's Product Lead for AI and ML Tech, Taylor McCaslin.